**Checklist: adopting the turn-scoped beta for a Claude Fable 5.1 batching nudge (Python SDK)**

A batching nudge is one sentence at the end of the current request that asks Claude Fable 5.1 to send independent tool calls together in an agent loop:

```python
BATCH_NUDGE = (
    "First privately list what you need next; then request every item "
    "that doesn't depend on another's result in this one response."
)
```

**Starting point, with no beta.** The sentence travels inside the user message that returns tool results, as a text block positioned after the `tool_result` blocks. This is the correct placement for any loop that doesn't send the beta header.

**Switching to a turn-scoped system message:**

- [ ] Import `BetaMessageParam`, `BetaToolParam` and `BetaToolResultBlockParam` from `anthropic.types.beta` for the message list, the tool list and the results.
- [ ] Call `client.beta.messages.create` and pass the beta name, since turn-scoped system messages are in beta and require it:

```python
response = client.beta.messages.create(
    model="claude-fable-5-1",
    max_tokens=16000,
    betas=["mid-conversation-system-clear-at-2026-08-21"],
    tools=tools,
    messages=messages,
)
```

- [ ] Build new user turns from tool results alone.
- [ ] Follow each of those turns with a `role: "system"` entry in `messages` that sets `clear_at: "next_user_message"`. That combination is what makes the message turn-scoped:

```python
messages.append({"role": "user", "content": tool_results})
messages.append(
    {"role": "system", "content": BATCH_NUDGE, "clear_at": "next_user_message"}
)
```

- [ ] Append a new copy on each pass, and don't delete or rewrite the ones already sent, because doing so invalidates the thinking blocks that followed them.